**Does Claude Fable 5.2 hand off to another model when it declines?**

*A colleague told me refused Fable requests get rerouted automatically. My Go app on `claude-fable-5-2` just gets a refusal back. Is something broken?*

Nothing is broken. Refusal fallbacks for Claude Fable 5.2 are opt-in, and a refused request without them simply stops. Once you enable server-side fallbacks, a policy decline is re-served by the fallback model you named, inside the same call.

The recommended practice is to opt in by default in `claude-fable-5-2` code. In the Anthropic Go SDK, that means sending the `Fallbacks` parameter with the `anthropic.AnthropicBetaServerSideFallback2026_07_01` beta on `client.Beta.Messages.New`. This beta feature is documented only for the Claude API and Claude Models on Google Cloud (Anthropic managed).